**Q: I upgraded the Claude Agent SDK for TypeScript to 0.3.333. My app starts its own, older copy of Claude Code and passes stdio MCP servers. Is there anything I need to change?**

Yes, if that copy of Claude Code is older than 2.1.326. Version 0.3.333 made a breaking change: the default of the `mcpServersDelivery` option became `'initialize'`. In that mode the SDK sends your `mcpServers` in the initialize request instead of on Claude Code's command line.

Apps that start their own Claude Code older than 2.1.326 with stdio, HTTP or SSE `mcpServers` have two ways forward. Update Claude Code to 2.1.326 or newer, or set the option to `'argv'`:

```ts
mcpServersDelivery: 'argv'
```